**Handover note: the Claude call inside our inventory agent (Python SDK)**

You are taking over an agent that checks stock through tools and proposes reorders. Here is what to know about its use of adaptive thinking, the mode in which Claude decides whether and how long to reason.

The basic request pattern, shown without the agent's tools, looks like this:

```python
import anthropic

client = anthropic.Anthropic()
prompt = "Stock of item A fell faster than forecast. What should we check first?"

response = client.messages.create(
    model="claude-opus-5-6",
    max_tokens=16000,
    thinking={"type": "adaptive"},
    messages=[{"role": "user", "content": prompt}],
)

for block in response.content:
    if block.type == "text":
        print(block.text)
```

Keep the `block.type == "text"` test when you edit this. It finds the answer by block type, wherever the answer sits in `response.content`.

The reason is that adaptive thinking restarts its decision on every request. That suits our agent, whose steps swing between simple lookups and real planning, but it makes the response shape variable. During the tool loop, Claude might think before its first tool call, might think after any tool result, or might not think at all. Every handler must cope with a thinking block being present and with it being absent.

If the service is ever moved, the feature is stable on all of these: the Claude API, Amazon Bedrock, the bedrock-runtime variant of Amazon Bedrock, Claude Platform on AWS, Claude Models on Google Cloud (Anthropic managed), Claude Models on Google Cloud (Google managed) and Microsoft Foundry. Adaptive thinking is also eligible for zero data retention (ZDR), though Covered Models are subject to restrictions.